After a rehearsal call for a theatre fundraiser, Diego, the company's volunteer technician, wants to look at what was stored from that one finished meeting and then clear it out. For the real event he needs the credential for archiving locally.

According to the partner-built Zoom plugin's Meetings reference, in Anthropic's anthropics/knowledge-work-plugins repository, the Zoom Meetings API handles a specific meeting's archived files on one path with two methods:

```
GET    /past_meetings/{meetingUUID}/archive_files
DELETE /past_meetings/{meetingUUID}/archive_files
```

GET fetches them (`getArchivedFiles`) and DELETE removes them (`deleteArchivedFiles`). Both take the meeting UUID in the path.

The credential comes from a different endpoint, `GET /meetings/{meetingId}/jointoken/local_archiving`, which returns a meeting's archive token for local archiving (`meetingLocalArchivingArchiveToken`). That path uses `{meetingId}`, so Diego passes a different placeholder than in the other two calls. All three sit under the Archiving tag.